**Q: Do I need to list `managed-agents-2026-04-01` myself in the `betas` of my `anthropic_beta_vault`, or will requests go out without it?**

You don't need to list it. For the `anthropic_beta_vault` resource in the Anthropic Terraform provider, `managed-agents-2026-04-01` is always sent in the `anthropic-beta` header. The resource's optional `betas` argument, a List of String, names further values to send in that header, and they are added on top of two other sources: the always-sent `managed-agents-2026-04-01` value and the provider's own `betas`. A vault, which stores credentials for agents to use during sessions, can therefore be declared with no `betas` at all when it needs no additional header values.